# Decision guide: should admins reach the IP allowlist settings from anywhere?

An IP allowlist (beta) restricts a Claude Platform or Claude Enterprise organization to listed IP ranges, and it blocks admins and owners as well as other users. One checkbox creates an exception for the allowlist settings. The Claude Console labels it **Allow admins to access this settings page from any IP address**, and claude.ai labels it **Allow owners to access this settings page from any IP address**. Anthropic recommends selecting it.

**The case for selecting it.** The safety check at save time is narrow. The settings page tests only the address you are saving from, and ignores servers, teammates and wherever you connect from tomorrow. With the box selected, a blocked admin (an owner in claude.ai) can click **Open IP allowlist** and then either click **Add it** for their current address or turn the allowlist off. After they save and confirm, access can take up to 15 minutes to come back.

**The risk.** Someone who compromises an admin's or owner's session could rewrite the allowlist from a remote location.

**How to review changes.** Organizations that have set up the Compliance API get a record of allowlist changes in its Activity Feed, which makes those edits auditable.

**If you leave it cleared.** Recovery depends on reconnecting from a listed network or finding an admin or owner who is on one. Should nobody be able to reach the page, the remaining option is asking Anthropic support (support.claude.com) to disable the allowlist.